Harvest is a month away, and a vineyard's developer wants to upgrade the agent that enters grape weights into a desktop cellar program. It runs on Amazon Bedrock with `computer_20251124`. She wonders whether picking Claude Sonnet 5.6 over Claude Opus 5.6 would spare her a rewrite.

Neither choice does. On both models, computer use goes through the computer toolset, and the earlier computer use tools return a 400. Amazon Bedrock is no exception, even though it still accepts `computer_20251124` for Claude Opus 5.5 and Claude Sonnet 5.5.

The upgrade replaces the old entry with this one and drops the `computer-use-2025-11-24` beta:

```json
{"type": "computer_toolset_20260801"}
```

Her loop then reads each action from the `tool_use` block's `name` instead of `input.action`, handles several calls per turn, and echoes `"toolset_name": "computer"` in every `tool_result`.